A physicist leaving a combinatorial identity to run overnight asks what happens if the planning for a round keeps coming back unusable.

In `/math-proof:siege` (math-proof plugin for Claude Code), the `ledger.py` script checks each plan written by the judge sub-agent. The verdict `RETRY: <correction>` relaunches the plan judge as the next attempt, with the text after "RETRY: " added as the first paragraph of its brief; the check then runs again with the attempt number increased by one. The verdict `TAIL: <reason>` means the plan step failed three times. The reason is recorded in `state.md`, and the run leaves the round loop for the proof tail, where `proof.md` is drafted. There is one exception: if no `summary.md` and no `.answer.md` or `.partial.md` file exists, there is nothing to draft from, so the run stops and reports.